`senderIdentifier` and `recipientIdentifier` are optional filters on TRES Finance rollup rules, which aggregate repetitive sub-transactions, and the server restricts their use. `senderIdentifier` is valid only on INFLOW (incoming) rules and `recipientIdentifier` only on OUTFLOW (outgoing) rules, because on an outflow the sender is always the user's own wallet, and vice versa. Each also excludes a prefix field: `senderIdentifier` cannot be combined with `originalSenderPrefix`, nor `recipientIdentifier` with `originalRecipientPrefix`. The tres-rollup-rules skill of the TRES Finance plugin for Claude Code tells Claude never to propose a rule that breaks these constraints.